An analyst who wants to see a bond's analytics at a hypothetical price or yield can supply an override and run a what-if scenario in the LSEG Financial Analytics Plugin. The results cover yield, duration, convexity, DV01 (sensitivity to a one-basis-point yield change) and accrued interest. Four identifier types are accepted for the bond: ISIN, RIC, CUSIP and AssetId. On LSEG's LFA MCP Server, the tool that does this pricing and valuation is `bond_price`.